"What if the models just memorized the answers?" a reviewer writes on a proposal to lower effort for a pharmacy shelf-label tool's coding agent. The proposal cites Anthropic's cost comparisons of Claude models on SWE-bench Pro, a public coding benchmark, and models can reproduce parts of its tasks from training.

Anthropic checked. A model judge found strong signs of recall on some problems. With those removed, Anthropic recounted its comparisons for prompt caching, model choice, effort, model upgrades and re-running failures at higher effort. Every comparison kept its direction and every tie stayed a tie. Score gaps moved by less than 2 points, and no cost ratio changed by more than 11% of its value.

The developer's reply should include the limit: models might have seen the unflagged problems too, so recall isn't ruled out. A trial on the tool's own tickets completes the answer.